The `transparency_log_leaf_index` value on an Access Transparency event gives that event's position in the organization's transparency log (beta), counted from zero. It appears on events served by the Activity Feed of Anthropic's Compliance API. The field is a pointer, not a proof. Always verify inclusion, meaning check the proof that the event sits at that position under a signed checkpoint, before treating the event as committed in the log.